A `thinking` block in a Claude Sonnet 5.6 response has to go back to the Messages API unchanged during a tool-use loop, the cycle in which code runs a tool that the model called and sends the result in the next request. The rule covers every such block, including empty ones. Empty blocks are normal on Claude Sonnet 5.6, because by default a `thinking` block has a signature and no text.